**Q: What does Claude actually do inside You.com?**

Anthropic's customer story on You.com, a platform for research and workflow automation, lists four uses of Claude:

- Generating in-depth research reports by analyzing multiple sources
- Automating complex workflows for enterprise customers
- Providing coding assistance and analyzing data visualizations
- Offering customizable AI agents that users can configure for specific tasks

The story presents these as examples from a variety of use cases on the platform. It singles out You.com's Research Agent, which draws on Claude to deliver comprehensive and contextually relevant information, as a standout feature.